Suppose you ask Claude Tag for something in a Slack channel, and the task needs a system that your claude.ai account is connected to. Channel sessions normally act through service accounts that an admin provisioned, not through any member's account. Claude can still use your access for a task of yours, but only after you give approval. What it uses in that case are your personal connectors.